Brand-style, a skill in Anthropic's Small Business plugin, is meant to be used whenever the owner raises anything about the look or format of what the plugin hands them. Its description lists example requests: "update my brand," "we rebranded," "change my colors," "make the reports match our new look," "change how you give me reports," and "I want Word docs instead." The examples cover both visual branding and the format in which deliverables arrive.